Three wishes sit on the backlog of a birdwatching community site that converts members' field notes into sighting records. A decade of old notes should be converted cheaply, the team wants to size a request before sending it, and new notes should fill the screen while Claude is still writing.

Structured outputs, which make Claude's responses follow a schema, work with a Claude API feature for each wish. Batch processing handles structured outputs at scale with a 50 percent discount, which suits the archive. Token counting measures a request without compiling the schema, the step the API performs before Claude runs on a JSON outputs request. Streaming delivers the structured output in pieces for the live view.

The same compatibility doesn't extend to citations or message prefilling, neither of which can be combined with JSON outputs (`output_config.format`).